The status `success: No agent activity` on a pull request means that a scan found no sign of a configured AI agent, so no human-approval count was applied. Three signals would have revealed an agent: a matching committer email on a commit, a matching bot login, or an `APPROVED` review left by a bot. This scan of commits, author and reviews runs whenever the PR is opened, receives a push or gets a comment, and it is the first step of Agent Approval Check from the anthropics/claude-code-action repository.